**What a long-running thread can use when context fills up**

A team running an assistant on message threads can't have its own code pick the moment and request a summary through the `compaction` parameter. That mechanism, on-demand compaction (beta, `compact-2026-09-04`), doesn't work with threads. What remains depends on the platform. With the Claude API, Claude Platform on AWS, or Claude in Microsoft Foundry, a single form of compaction at a token threshold is accepted in a thread, and the feature to look up is threshold compaction.